A growth marketer at a software startup tested two versions of a launch email. Now he wants to review the outcome and prepare the follow-up message in one sitting.

The Brevo plugin for Claude, listed in the Claude marketplace, has four tools for this work. Three deal with email campaigns: `email_campaign_management_get_email_campaigns`, `email_campaign_management_get_email_campaign` and `email_campaign_management_create_email_campaign`. The fourth, `campaign_analytics_get_ab_test_campaign_result`, is for A/B test results, meaning the comparison between versions of a campaign.

With his Brevo account connected, he can ask Claude in plain language how the launch campaign performed and what the test showed, then ask for a draft of the follow-up. That draft is saved to his Brevo account for review. The listing states that Claude will never send or schedule email campaigns, so that step remains his.